Grace, who is studying for the bar after graduation, keeps reviewing Torts because it feels good and has not opened Property in weeks. She needs a plan that stops her from doing that.

Part 3 of the setup interview in Anthropic's law-student plugin, `/law-student:cold-start-interview`, takes about a minute and asks three questions: what comes easy, what's hard, and what she keeps not studying. About the last one, the skill says: "Everyone has one. That's the thing to drill."

Her answers feed `/law-student:study-plan` and `/law-student:bar-prep-questions`. Weak areas and avoided subjects receive more scheduled time and more drill sessions than strong ones. If Grace names Torts as easy and Property as the subject she avoids, Property gets the larger share of her schedule and her drilling.